`webhook-id` is the request header that an Inference hooks AI security server deduplicates on. That server is the HTTPS service a Claude Enterprise organization (the only eligible kind) runs to return allow or deny verdicts. Two properties make the header an idempotency key. First, every delivery gets a unique value. Second, when Anthropic retries after a failed connection attempt, the retry carries the original value. A `webhook-id` the server has already seen therefore marks a repeat of the same delivery, and an unseen value marks a new one.